Notes that an agent needs next week cannot rely on pruning or summarizing the current conversation, because context editing and compaction on the Claude API act only within a session. To outlast a process restart, the state has to be written somewhere that a new session can read it. Having Claude keep it in files inside a memory directory, writing them in one session and reading them in another, is the memory pattern.